**Abandoning a dead end or clearing space between tasks**

After a line of work in Claude Code turns out wrong, cutting the conversation back to an earlier turn lands on content that the prompt cache already holds, so no new prefix has to be built. `/rewind` does that, and it is a better fit than compaction for dropping a path completely. When one task is finished and another is about to start, summarizing right then keeps compaction's overhead from arriving automatically in the middle of work. The command for that deliberate timing is `/compact`.